**Q: Everyone at my company says not to touch the old system because it works. Does Anthropic's Code Modernization Playbook have anything to say about that attitude?**

It does. Anthropic's Code Modernization Playbook says organizations develop a culture of fear around touching "working" legacy systems, and that "working" often means "we're afraid to verify if it actually works correctly." The playbook links this fear to lost documentation and the departure of the systems' original designers. It describes the outcome as paralysis that shows up in risk-averse behavior: teams know change is necessary but fear the potential consequences of attempting it, which leads to a status quo that becomes increasingly untenable.